**Retiring organization resources: which method each one has**

How an organization resource is retired in the Anthropic TypeScript SDK's beta API depends on the resource. Invites and external storage entries cannot be archived through the SDK; the method they offer is `delete`. Service accounts, federation issuers and federation rules are the reverse case: the SDK gives them no deletion method, and the one they offer is `archive`.

```ts
// client: SDK client; params: request parameters
client.beta.organization.invites.delete(inviteID);                                 // invites have no archive
client.beta.organization.serviceAccounts.archive(serviceAccountID, { ...params }); // service accounts have no delete
```